A newly hired HR business partner, Tomás, installed the employment-legal plugin from Anthropic's anthropics/claude-for-legal repository and went straight to adjusting its settings with `/employment-legal:customize`. He had never run the setup, so there was nothing to adjust.

The `customize` skill tells Claude to begin by reading two files: the plugin config and the shared company profile one level up.

```
~/.claude/plugins/config/claude-for-legal/employment-legal/CLAUDE.md
~/.claude/plugins/config/claude-for-legal/company-profile.md
```

If the plugin config does not exist, or still contains `[PLACEHOLDER]` values, Claude is instructed to say: "You haven't run setup yet. Run `/employment-legal:cold-start-interview` first — customize is for adjusting a profile you already have." Tomás therefore needs to complete the cold-start interview, the plugin's first-run setup, and can come back to `customize` once a real profile exists.